**Which IDs do I need to remove a Bundle from a Slack channel?**

*I've got the Bundle ID and the channel ID. Is that enough to detach with the Python SDK?*

The channel ID isn't what the call takes. In the Claude Tag API (beta, Claude Enterprise only), each attachment of a Bundle is a Bundle target with its own `btgt_` ID. Detaching needs that ID plus the Bundle's `capp_` ID:

```python
client = anthropic.Anthropic()

deleted_target = client.beta.organization.claude_tag.bundles.targets.delete(
    "btgt_011CZkZpBv9yQd6wKhAr8MnU1CZkZwPd5fSj8tMxUr3ZcH",
    bundle_id="capp_011CZkZjLP1cWxj5EtMmdgbq",
)
```

If you didn't save the target ID when attaching, look up where the Bundle is attached. That gives you the `btgt_` ID and reveals any other attachments that would keep the access in place. The key needs `write:claude_tag`.